Inside an isolated VM, Tomas kicks off a long dependency upgrade in the background, having asked Claude Code to skip approvals. The session does not skip them, and it shows this notice:

```text
Bypass permissions was requested at launch and ignored · if that was you, ~/.claude/settings.json needs "skipDangerousModePermissionPrompt": true
```

A Claude Code background session honors a request for `bypassPermissions`, the mode that disables most permission prompts, only when it finds acceptance of the bypass permissions warning in user or managed settings. Tomas had set the key only in `.claude/settings.local.json`, so his `--dangerously-skip-permissions` was ignored and the session started in Manual mode.

He adds the key to `~/.claude/settings.json`:

```json
{
  "skipDangerousModePermissionPrompt": true
}
```

Then he starts a new background session. Bypass mode should be used only in isolated containers or VMs.